`Anthropic(api_key=API_KEY)` builds the Python SDK client in the setup cell of the Claude Cookbook notebook on memory and context management. A check on `API_KEY`, the variable for the Anthropic API key, comes first: if no key is set, the cell raises a `ValueError` and the client is never created.

```python
from anthropic import Anthropic

if not API_KEY:
    raise ValueError("ANTHROPIC_API_KEY not found. Copy .env.example to .env and add your API key.")

client = Anthropic(api_key=API_KEY)
```